What was decided about a tool call, and which policy decided it, are reported separately in Claude Managed Agents. For the decision, read the string `evaluated_permission` on the tool-use event, which is one of `"allow"`, `"ask"` and `"deny"`. For the policy behind that decision, read the `type` of the event's `evaluation` object, where names such as `always_allow`, `always_ask` and `auto` appear. Because `evaluation` is present on most events and not on all of them, check that the object exists before reading its `type`.